Halima coaches a debate team and keeps her rulebooks and case files in a Claude project. During tournament season her questions seem to use little of her allowance. After the summer holiday, her first question back appears to take a noticeably larger share, and she wonders whether something broke.

This is how project caching works. Documents uploaded to a Claude project are cached, meaning kept ready for future use. When that content is referenced again while it is still cached, the cached portions count less against usage limits than new content does. Caches expire after a period of inactivity, however. If Halima returns to the project after a long break, her first message counts the project content in full again. Nothing needs fixing: the saving applies only while the content remains cached, and the larger cost after a long absence is expected.